A secondhand record store has 2,500 vinyl albums to describe, and its developer imagines one worker agent per album, all going at once. She searches for a setting that raises the parallelism.

No such setting exists. Dynamic workflows in Claude Managed Agents (beta) let an agent start a run that spreads many-piece work over threads, each a separate agent context, under two server-set limits that can't be configured:

- 64 threads working at once in one run today. The run creates no more until one finishes, and the API doesn't promise this number.
- 1,000 threads over a run's life. A run that goes over the server's limit ends with `result.error.type: "thread_limit_error"`.

A thread per album would far exceed the second figure, so one run needs fewer threads than albums. Her code also shouldn't treat 1,000 as a hard ceiling, since a run's thread count might still pass it.